# Case study: a restricted Linux host and Claude Desktop

An administrator wants Claude Desktop users to open SSH remote sessions, which run a remote server and Claude Code on the host. The Linux host mounts home directories `noexec`, has SFTP turned off, and sets `vm.overcommit_memory` to `2`. Each restriction has its own consequence.

**The `noexec` mount.** Claude Desktop normally runs both programs from the SSH user's home directory. Hosts that block this, through `noexec` or an application allowlist, call for preinstalling them, as does a policy in which root installs programs. She preinstalls both and turns on `sshHostProgramsPreinstalled`. Home directories stay writable, because they hold the remote server's socket, token, and log, uploaded files, and synced plugins with their programs. `noexec` or an allowlist can still stop those plugin programs.

**No SFTP.** A session can start on a Linux or macOS host without it. Devices need Claude Desktop 3.1623.0 or later and the OpenSSH client, since the built-in client requires SFTP. She confirms that the host has a POSIX shell with `sh`, the standard Unix tools, `base64` or `openssl` for Base64 decoding, and `sha256sum`, `shasum`, or `openssl` for SHA-256. Setup fails otherwise.

**The memory setting.** With Claude Desktop 18.57950.2 or later, this value of `vm.overcommit_memory` may keep Claude Code from starting, as may some `ulimit -d` values under 7 GB. Where `vm.overcommit_memory` is `2`, Claude Desktop sets `BUN_JSC_structureHeapSizeInKB=524288` to reduce the memory that Claude Code reserves. Any launcher that starts Claude Code on the host must forward the variable. One that runs its own copy of Claude Code or finds Claude Code itself needs the variable set inside it before that copy is updated.